Multiple `cache_control` breakpoints, up to 4, are allowed in one Claude Messages API request. Prompt caching offers three reasons to use more than one. Sections may change at different frequencies, as when tools rarely change but context updates daily. A developer may want tighter control over exactly what gets cached. Or a growing conversation may push its breakpoint 20 or more blocks past the last cache write, where an extra breakpoint ensures a hit. If automatic caching is also enabled, it takes one of the 4 slots.